**Q: I've worked with the Claude Compliance API for a while and now want a transcript of a Cowork session that ran in Anthropic's cloud. I expect to see tool calls and their results in there, but no thinking blocks. Correct?**

Correct. The Claude Compliance API calls these remote sessions, meaning Cowork sessions that run in Anthropic-managed cloud environments, and this endpoint retrieves the transcript of one of them:

```
GET /v1/compliance/apps/sessions/remote/{claude_remote_session_id}/messages
```

The transcript contains user prompts, assistant responses, and tool calls and results. Thinking blocks are not included, and images are left out as well. Note that the path parameter here is named `claude_remote_session_id`.